The config file of a comic-book lettering pipeline holds four separate tables of allowed models, one for each mix of platform and API, covering the step where a fast model asks a stronger one for direction. Its maintainer wonders how much is duplication.

That step uses the beta advisor. The Claude API and Claude Platform on AWS both support it for these models:

- Claude Fable 5.2, 5.1 and 5
- Claude Opus 5.6, 5.5, 5, 4.8, 4.7 and 4.6
- Claude Sonnet 5.6, 5.5, 5 and 4.6
- Claude Haiku 5.5 and 4.5

Within each platform, the Messages API and Claude Managed Agents have identical lists, so two tables suffice. The Claude API table adds Claude Mythos 5.2, 5.1, 5 and Mythos Preview. Being supported doesn't make every combination legal: the working model (executor) and the advisor must still form a valid pair.